**Q: After I send a delete request for a Plugin, how can my script tell that it worked? Is the response empty?**

It has a body. When the Delete Plugin endpoint of the Claude Plugins API (`DELETE /v1/organizations/plugins/{plugin_id}`, Claude Enterprise organizations only) succeeds, it answers with HTTP 200 and a `DeletedPlugin` object:

```json
{
  "id": "plugin_01JyHfbRkZvD1gW7oTqXc3Ne",
  "plugin_id": "plugin_01JyHfbRkZvD1gW7oTqXc3Ne",
  "type": "plugin_deleted"
}
```

The `type` field is always `plugin_deleted`, and `plugin_id` tells you which Plugin was deleted. The third field, `id`, repeats the same ID but is deprecated. Your script can check for status 200 and confirm that `plugin_id` matches the ID it sent.